The `starting_at` value in a Claude Code Analytics API request identifies the single day whose aggregated metrics are returned. Despite its name, it doesn't open a date range: `starting_at=2025-09-08` yields Claude Code data for September 8, 2025 and no other date. Metrics become available with a delay of up to 1 hour, which exists to keep the data consistent.